A film post-production house has issued a fresh secret for its render farm. Saving it for Claude collides with an older credential, and after reading that one, the pipeline engineer decides that the new one should take its place.

The collision is `credential_already_exists` (status `409`) in the Claude Tag API, a beta for Claude Enterprise organizations: the Bundle already has a credential with the same hosts and path prefixes, identified in `error.details.credential_id`. The credential types decide the method.

* **Same type:** update the existing credential with the new secret and settings, sending `null` for every optional field that isn't used. If the error came from updating a different credential, that one can be deleted.
* **Different type:** delete the existing credential and resend the request. Deletion can't be undone, and the resent request can still fail with another error.

The replaced secret might be someone else's and can't be restored.